A ticket lands with Hana, a network engineer at a publishing house: "Install the proxy that Claude in Slack needs." She has reserved a server and cannot work out what to put on it.

Two components of Claude Tag have similar names. Agent Proxy is the network layer that adds credentials to Claude's outbound requests, and Anthropic runs it for Anthropic-hosted environments. A self-hosted Agent Proxy is a separate thing that an organization runs in its own network, where it carries the outbound traffic of sessions in a self-hosted environment.

Hana's first step is to find out which kind of environment, meaning the sandboxed compute configuration a session runs in, her company uses. If it is Anthropic-hosted, Anthropic operates the proxy. The proxy she would run in her own network goes with a self-hosted environment.